Students using a language-practice app type one reply after another. In the usage logs, a student's new message often stops reusing the stored conversation partway through, although the app sends the history back unchanged. The app runs on Claude Haiku 4.5 through the Claude API, with thinking and prompt caching turned on.

The cause is how this model treats thinking blocks, the parts of a response that hold Claude's reasoning. By default, Claude Haiku 4.5 keeps only the thinking of the turn in progress. A user message that isn't a tool result, such as a student's typed reply, removes every earlier thinking block. The cached messages then miss from the first removed block onward, while cached tools and the system prompt are kept.

Thinking block clearing can change that default. Claude Haiku 5.5 keeps thinking from all earlier turns, which allows cache hits across a conversation but uses more context window.